The `User-Agent` header of a self-hosted Claude Managed Agents server names the server software and its version. It is present on every model call and every request to list models. Where it reaches Anthropic, as on calls to the Claude API and to Microsoft Foundry, Anthropic can use it to count usage of self-hosted Managed Agents. The header alone does not identify your deployment. On Claude API calls, your organization is identified by the server's credential.